Leila administers the Anthropic organization of a small design agency. She sent a request to take an old integration's identity out of the default workspace, got a 200 back, and ticked the task off. Later she finds that the identity is still a member.

Nothing broke. With the Claude API's Delete Service Account Workspace Member endpoint, `DELETE /v1/organizations/workspaces/{workspace_id}/service_accounts/{service_account_id}`, a request against a service account's implicit default-workspace membership returns 200 but is a no-op. The membership persists.

So the status code alone doesn't tell Leila that the service account has left. The response body doesn't either, since its `service_account_id` and `workspace_id` are the IDs named in her request. She updates her checklist so that a 200 on the default workspace is not recorded as a removal.